# Decision Guide: How Members Sign In to Connectors (Claude Enterprise)

Each custom role on a Claude Enterprise plan has a **How members connect** dropdown on its Connectors tab (Organization settings > Roles). It determines whether people with the role sign in to connectors with their own accounts or are connected through the organization's identity provider (IdP).

**Pick "Individually"** when each member should sign in to each connector with their own account.

**Pick "Managed authorization (beta)"** when members should be connected automatically through the IdP, with no sign-in of their own. This option is in beta.

**Pick "Set per connector"** when a single answer doesn't fit. It lets you choose Individually or Managed authorization separately for each connector.

## Should future connectors follow the same method?

Select Individually or Managed authorization in the **All connectors** row, the top row of the tab. That choice is the baseline for all connectors at once, and connectors you add later pick it up too. Treat it as the role's default and override the connectors that need something different.

## What happens if the IdP has a problem?

A connector can have Individually and Managed authorization turned on together. Claude then attempts managed authorization first. Should that attempt fail, members can still sign in with their own account, so they keep access to the connector while the IdP issue is resolved.

Role changes may take up to 15 minutes to take effect, and members may need to refresh their browser before they see updated access.